`entity_info` in a Claude Enterprise audit log describes the entity, meaning the thing affected by an event, and follows a four-field structure. `type` is an `AuditEntityType` giving the kind of entity, and `uuid` is a `str` holding its UUID. `name` has the type `str | None` and gives the entity's name when available. `metadata` has the type `dict[str, Any] | None` and holds related metadata when available.